**Troubleshooting: The Claude API Cost Pass Found Nothing to Change**

**Symptom.** You ran `/claude-api cost-optimize` on a project that calls the Claude API, ranked the candidate levers (possible cost reductions such as caching, batching or lower `effort`), and none of them cleared the ranking floor that a lever must reach to be recommended.

**Diagnosis.** The pass did not fail. "No changes recommended" is a successful result of the workflow. Write those words directly, and resist adding a marginal lever to fill the report.

**What to deliver.** The pass still ends in its two deliverables. The cost profile and plan is the first. The changes are the second, and in this situation that deliverable is simply the statement that none are recommended.

The profile and plan remains useful. It holds the scope, quality bar and baseline you started from, along with the token profile. Ordinarily it also names the chosen levers and their measured expectations. With none chosen here, the account of skipped levers does most of the work: give the reason each was set aside, and note any that were unavailable on the project's platform, so that a later engineer does not argue the same points again.

**Report layout.** Keep the usual section order:

1. Scope, quality bar, baseline, platform, and pages fetched with dates
2. Token profile
3. Ranked shortlist
4. Proposed changes
5. Levers skipped and why
6. Next step or approvals needed

The last section normally holds a request for measurement budget or an eval prerequisite. In this case it carries its third possible value, "no changes recommended".